**Updating a vault on Google Cloud (Anthropic managed)**

*What URL and auth do I use to edit a Claude Managed Agents vault from Google Cloud, the Anthropic managed option?*

On Google Cloud (Anthropic managed), the request goes to `claude.googleapis.com`, with your project and workspace ID in the path under `locations/global`, followed by `invoke/v1/vaults/$VAULT_ID`. The example gets its bearer token from `gcloud auth application-default print-access-token` and sends the version and Managed Agents beta headers:

```bash
curl https://claude.googleapis.com/v1/projects/$ANTHROPIC_GOOGLE_CLOUD_PROJECT/locations/global/workspaces/$ANTHROPIC_GOOGLE_CLOUD_WORKSPACE_ID/invoke/v1/vaults/$VAULT_ID \
    -H 'Content-Type: application/json' \
    -H 'anthropic-version: 2026-10-21' \
    -H 'anthropic-beta: managed-agents-2026-04-01' \
    -H "Authorization: Bearer $(gcloud auth application-default print-access-token)" \
    -d '{
          "display_name": "Example vault",
          "metadata": {
            "environment": "production"
          }
        }'
```

That call renames the vault and upserts its `environment` metadata key.